**Claude Managed Agents: how the hosting options developed**

Claude Managed Agents first launched as a hosted service on the Claude Platform, with Anthropic running the infrastructure. Anthropic later added self-hosted sandboxes (a sandbox is where the agent's code runs) for teams who needed their code to stay in their own environment. In November 2026 came self-hosting of the whole service, released in private beta.